`client.messages.batches` is where the Anthropic Python SDK keeps its message batch methods, nested under the Messages resource of the client. Its `create(**params)` method sends POST `/v1/messages/batches`, and `retrieve(message_batch_id)` sends GET `/v1/messages/batches/{message_batch_id}`. Both return a `MessageBatch`. The `list(**params)` method sends GET `/v1/messages/batches` and returns a page of batches typed `SyncPage[MessageBatch]`.

```python
batch = client.messages.batches.create(**params)            # MessageBatch
batch = client.messages.batches.retrieve(message_batch_id)  # MessageBatch
page = client.messages.batches.list(**params)               # SyncPage[MessageBatch]
```